**Which edit type to name for which context problem (Claude API, beta)**

When piled-up tool output is filling an agent's context window, the fix is tool-result clearing, requested in `context_management` with the type `clear_tool_uses_20250919`. When the whole conversation has grown long and should be replaced by a summary, the fix is compaction, requested with the type `compact_20260112`. In Python the type fields look like this:

```python
"type": "clear_tool_uses_20250919"   # tool-result clearing
"type": "compact_20260112"           # compaction
```

Both entries can sit in the same `"edits"` array. A Claude Cookbook run combining them enabled `betas=["context-management-2025-06-27", "compact-2026-01-12"]`.